Yuki manages a catering kitchen, and order changes arrive in Zoom Team Chat faster than she can act on them. She would like a tool that nudges her later about a specific message, cancels the nudge once it is handled, and shows every nudge she has set.

The Chat Reminder tag in the Zoom Team Chat API has three operations:

```
POST   /chat/messages/{messageId}/reminder   createReminderForMessage
DELETE /chat/messages/{messageId}/reminder   deleteReminderForMessage
GET    /chat/reminder                        listReminders
```

Creating and deleting a reminder share a path tied to the message's `messageId`, with POST to create and DELETE to remove. Listing reminders uses a separate, shorter path, `/chat/reminder`. Each path follows the base URL `https://api.zoom.us/v2`. This inventory appears in `team-chat.md` within the Zoom plugin for Claude, which mirrors Zoom's official API Hub OpenAPI document.